An event-planning service has separate agents for venue research, catering and scheduling. A home-made dispatcher decides which one receives each piece of a job, and the developer would rather have a lead agent hand out the work.

Claude Managed Agents supports this with the optional `multiagent` field, passed to `agents.create()` for the lead agent. It sets the roster of agents that this agent may delegate to. Its shape is:

```
{type: "multiagent_20261001", subagents: {type: "enabled", predefined_agents: [...]}, workflows: {type: "enabled"}}
```

The roster goes in `subagents.predefined_agents`, which is where the venue, catering and scheduling agents are listed. The `workflows` part controls dynamic workflows, which are on unless disabled, so a team wanting only roster delegation has to turn them off. Workflow runs also call for an added line in the agent's system prompt.